**From emailing a link to being discoverable**

The product manager of a small invoicing app has a hosted integration that lets Claude call the app's tools. Today customers only get it if support emails them the server's address to add by hand. She wants people to come across it inside Claude without needing that email.

The route is publishing to the directory. Her integration is an MCP server, which people using Claude see as a connector, and to let them find it in Claude her developers submit the server for review for publication in the directory. For use on claude.ai, in the Claude desktop and mobile apps, or in Cowork, the server has to be hosted at a public HTTPS URL rather than `localhost`. Sign-in should be in place before real users connect. Her team can also try it first as a custom connector, added by URL to their own Claude account.